**Troubleshooting: no version 13 upgrade steps in the Anthropic C# SDK repository**

**Symptom.** A developer wants to move a project to version 13 of the Anthropic C# SDK, the library for calling the Claude API from C# code. They open the `anthropics/anthropic-sdk-csharp` repository, find its migration document, and see a heading followed by a single sentence. The document has no numbered procedure, no list of changes and no before-and-after code.

**Cause.** Nothing is missing or truncated. The migration document in the C# SDK repository is a pointer by design of its content: its one sentence tells readers that, to upgrade to version 13 of the SDK, they should follow the migration guide in the Claude API docs. A migration guide is the set of instructions for moving existing code to a newer version of a library, and for version 13 of the C# SDK those instructions are published with the Claude API docs.

**Resolution.** Leave the repository document, open the Claude API docs, and follow the migration guide there.

**Which location does what**

| Location | Role in a version 13 upgrade |
|---|---|
| Migration document in `anthropics/anthropic-sdk-csharp` | Redirects the reader and holds no steps |
| Migration guide in the Claude API docs | The guide to follow for the upgrade |